RICE is a prioritization score that the roadmap-update skill of Anthropic's Product Management plugin defines as RICE = (Reach x Impact x Confidence) / Effort. Each initiative is scored on those four dimensions before the calculation. Reach counts how many users or customers the initiative will affect in a given time period, and the skill asks for a concrete number such as "500 users per quarter". Effort is measured in person-months of work and includes engineering, design and any other functions.